A `max_tokens: 0` request, the form used to keep a Claude prompt cache warm, is rejected by the Claude API when it sets `thinking.type: "enabled"`, structured outputs, or a forced tool choice. Workloads that use any of these should buy the 1-hour cache duration instead of sending keep-alive requests. The default adaptive thinking on Claude Fable 5.1 and Claude Fable 5.2 is not affected and works with `max_tokens: 0`.